Seventeen Claude models can have their older context summarized automatically in Messages API requests on Microsoft Foundry (hosted on Anthropic) and Claude Models on Google Cloud (Google managed). Claude Haiku 5.5 is the only Haiku entry. Sonnet has four (4.6, 5, 5.5, 5.6), and Opus has six (4.6, 4.7, 4.8, 5, 5.5, 5.6). Claude Fable and Claude Mythos each contribute versions 5, 5.1 and 5.2. The beta feature that these models support there is threshold compaction, which triggers when input tokens reach a set count.